In Claude Managed Agents, a beta feature, the session is a stateful resource. Each session runs an agent in its own isolated sandbox, and its transcript persists until you delete it. That persistence is stated together with the product's zero data retention (ZDR) status, which is "Not eligible". One exception exists: self-hosted Managed Agents, where sandboxes run on your own infrastructure, under Legacy ZDR.